**Q: I'm defining an agent in Terraform for Claude Managed Agents on Amazon Bedrock. What do I give as the model, and how do I let it use a memory store?**

With the `anthropics/anthropic` provider (beta) on `platform = "bedrock"`, an agent's model is an inference profile ID. One example is `us.anthropic.claude-sonnet-5-5`.

Memory store use needs an entry in the agent's `tools`. The provider keys `tools` entries by type, so the entry to add looks like this:

```hcl
{ memory_toolset_20261030 = {} }
```

For the rest of the agent's arguments, use the resource's page on the Terraform Registry and avoid copying an API request body, since the shapes can differ. On this platform, stick to the provider's Amazon Bedrock resource types.